A coding assistant kicks off a test suite that takes several minutes. Its developer wants Claude to hear back at once that the tests have started, without the loop blocking until they end.

On the Claude API, with a model that supports async tools, she makes the call async by sending a running result as its first result:

```json
{
  "type": "tool_result",
  "tool_use_id": "toolu_01",
  "content": "Started job 12. The tests are still running.",
  "status": "running"
}
```

The `status` of `running` marks the work as unfinished, and the test output follows later. Only a call to a custom tool can be async, which her test runner is. If Claude's response contained other calls, such as a file read, she answers them in the same message as usual. The request must also declare the wait tool (`wait_20261101`) in `tools`.